Products, filters and user invitations are handled by nine tools in a Claude plugin for selling to the public sector. Persona filters and authority-level filters each have a list tool and a manage tool (`list-persona-filter`, `manage-persona-filter`, `list-authority-level-filter`, `manage-authority-level-filter`), and `list-filter-options` completes the filter group. Products are covered by `create-product`, `list-products` and `update-product`, while `invite-user` stands alone. All nine come with Pursuit, listed in the Claude marketplace on claude.com.